The same piece of Claude's reasoning is treated differently over the course of a conversation. It is charged as output in the request that produces it. If it is carried into a later request, either within the same turn or across turns on a model that retains it (Claude Sonnet 5.6, for example), it is charged as input there. It uses the context window in each case. Only while it belongs to the current request does it count toward `max_tokens`.